The Anthropic Software Directory Terms and the Anthropic Software Directory Policy are the two documents that govern plugins listed in Anthropic's directory. Every plugin in the directory must comply with both. A developer who submits a plugin from a GitHub repository through the developer portal at claude.ai/directory/manage is submitting it to a directory where these two documents apply.